How many scheduled jobs does it take to keep a security log complete? A platform engineer at a podcast-hosting service wants fast alerts on security sign-offs and a record with no holes, without maintaining two codebases.

For Security posture activities (changes to a person's recorded statement about a security control) in the Compliance API Activity Feed on Claude Platform, the answer is two schedules sharing one loop. Both request `org_security_control_attestation_updated` activities, page through the results, and store only unseen `id` values in the security information and event management (SIEM) system. Only the look-back window differs:

- The frequent run sets `created_at.gte` to 4 hours ago and runs as often as alerts need, for example every 5 minutes.
- The daily run uses a 15-day window.

Both are needed because these activities can become queryable late, with a `created_at` already in the past.